The code execution tool of the Claude API first appeared in beta on May 22, 2025. In that original version, it enabled Claude to run Python code in a secure, sandboxed environment, and files uploaded through the Files API could be referenced in it. The Python-only version was later replaced: on September 2, 2025, Anthropic launched v2 in beta, with Bash command execution and direct file manipulation, including writing code in other languages.